**Q: Hi! I'm reading through `sources` on `anthropic_beta_claude_tag_slack_workspace` and can't find an ID under `slack_default` or `default`. Am I missing something?**

Nothing is missing. In this resource of the Anthropic Terraform provider (public beta), `sources` reports the settings level each setting comes from, and some levels list no nested attributes at all. That is the case for `slack_default` under `enabled`, `environment_id` and `guest_policy`, and for `default` under `environment_id` and `guest_policy`.

The channel and workspace levels are the ones that carry identifiers. A `slack_channel` level exposes `slack_channel_id`, starting with `slch_`. Under `enabled` and `environment_id`, `slack_workspace` exposes `slack_workspace_id`, starting with `slws_`. The `slack_grid_channel` level holds a `slack` block with Slack's own `channel_id` and `workspace_id`.